**Am I remembering right that someone at Sigma said data safety was why using AI models inside Snowflake mattered to them?**

You are. Jake Hannan, Head of Data at Sigma, is quoted in Anthropic's case study on Snowflake's integration of Claude. He said: "Being able to access world-class AI models, all within our trusted Snowflake environment, has been instrumental in giving our team the freedom to explore AI use cases without worrying about the safety of our data." His point was that having the models available inside Snowflake let Sigma's team explore AI use cases without that concern.